**Q: Why wasn't the single-agent-loop-kit example sure about keeping diagnostics as a tool? What would change the call?**

A better log tool could change it. In the support-desk example plan in Anthropic's single-agent-loop-kit repository, the `diagnostics` subagent got the verdict `as-tool` (the main agent calls it as a tool) with medium confidence. It read about 31k tokens per call, from a 900-line log where about 7 lines matter.

The plan left an open question for owners: could the `fetch_device_logs` tool return only ERR/WARN lines, or search the log? If so, diagnostics might be a `fold` with a better tool instead of `as-tool`, meaning its work would move into the main agent. The 2026-10-08 plan raised this as a possibility and did not settle it.